S&P Global's earnings-preview-single skill has a specific rule for management quotes on page 1 of its earnings preview. Claude takes key quotes from the company's most recent earnings call and weaves them into the thesis narrative where they are relevant, so that they act as supporting evidence for thesis points. Each quote is formatted as an indented blockquote. The skill tells Claude not to collect them under a separate heading.